When an idea is ready to be built, the result might be an analysis, a polished document, a spreadsheet, a presentation, or a prototype of a website or interactive tool. Anthropic said on November 20, 2025 that users of the Claude apps can get this work done inside the conversation itself, with Claude running the analysis, creating the documents, spreadsheets and presentations, or helping with the prototype.